**Should I hold back a customer's `passthrough` ID until their open chats finish, and only tag new conversations?**

No, send the ID anyway. A `passthrough` user profile represents a company that buys Claude API access from you, and its `uprof_` ID belongs on every request you make for that company.

Conversations already in progress do go from no ID to a `passthrough` ID, so expect three effects in them. The API can drop earlier thinking blocks, and Claude then answers without that reasoning. Token counts can omit those blocks. A request to continue a message thread returns `404`, and the SDK thread helper then replays the conversation in a new thread. Once you start, keep the same ID on every request in each conversation, including token counting requests.